A newly hired commercial counsel, Leila, has just installed a plugin for contract work and wants to know what to type first, second and third.

The quick start for the Commercial Counsel plugin in Anthropic's claude-for-legal repository has three steps. First, she gets interviewed so the plugin can learn her team's playbook, meaning its contract positions:

```
/commercial-legal:cold-start-interview
```

Second, she reviews a contract by giving the review command a file name:

```
/commercial-legal:review vendor-msa.pdf
```

Third, she sees what is renewing:

```
/commercial-legal:renewal-tracker
```

The interview comes first because it writes the practice profile that every other skill reads before doing anything. The review returns a deviation-by-deviation memo against her playbook, and the tracker lists everything with a cancel-by deadline in the next 90 days.